**I've been looking at the SignNow integration for Claude, and I had the impression that its embedded tools have no template versions. Is that correct?**

That impression is mistaken. The SignNow MCP server, which connects Claude to a SignNow account, has six tools for embedded workflows, and half of them are template variants. The three base tools cover invite, sending and editor:

- `create_embedded_invite`
- `create_embedded_sending`
- `create_embedded_editor`

Each one has a counterpart whose name adds the suffix `_from_template`:

- `create_embedded_invite_from_template`
- `create_embedded_sending_from_template`
- `create_embedded_editor_from_template`

Together these six make up part of the 16 tools shown in the SignNow listing on the Claude marketplace.